`ANTHROPIC_AWS_WORKSPACE_ID` tells a Claude Platform on AWS client which Claude workspace its requests are routed to. The value is required and has no default; a constructor argument can supply it in place of the variable. With this variable and `AWS_REGION` both set, the TypeScript client for this Anthropic-operated service needs no arguments:

```typescript
import AnthropicAws from "@anthropic-ai/aws-sdk";

const client = new AnthropicAws();
```

An SDK client that finds no workspace ID throws at construction. The `ant` CLI does not throw in that case, so run `ant auth status` to confirm the configuration.